A property-maintenance ticket router built on the Claude API has an eval script, which sends sample tickets through the app and grades the results. Its author handled rate limits with a bare loop that resends a request the instant it fails. Under load the run cost more than expected, and once the whole batch collapsed after a brief 429.

Both symptoms trace back to the zero-delay loop. Under rate limits it multiplies cost without showing it, and it can turn one transient 429 into a torn-down batch. When a call returns a 429 or an overloaded error, the eval runner should back off with jitter, meaning a wait with random variation added before each retry. It should also cap the number of attempts and store the retry count with the attempt. An API error that outlasts the cap goes to `errors.jsonl`.